Every time a user of Ahmed's code editor plugin adds a new Model Context Protocol (MCP) server, a dialog asks for a client ID, even when the plugin could have identified itself without help. Users find the dialog confusing.

MCP authorization (version 2026-07-28) treats that prompt as a last resort. A client that supports all registration options SHOULD try them in this order:

1. Use pre-registered client information for the server, if the client has it.
2. Use Client ID Metadata Documents (an HTTPS URL as client ID, pointing to JSON metadata) if the authorization server's OAuth metadata indicates support through `client_id_metadata_document_supported`.
3. Fall back to Dynamic Client Registration, deprecated as of 2026-07-28, if the metadata has a `registration_endpoint`.
4. Prompt the user to enter the client information if no other option is available.

Ahmed moves his dialog to step four.